Planning the request volume of a job that lists cloud Cowork or Claude Tag sessions and reads their transcripts means accounting for two allowances, since every such call is charged to both. One allowance is a request budget reserved for the remote list endpoint (`GET /v1/compliance/apps/sessions/remote`) and the remote messages endpoint, both limited to Claude Enterprise organizations. The other is common to the wider API: the shared Compliance API rate limit.